A cleanup script at a language-coaching company deleted the video from a class that a teacher still needed. The on-call developer, Andre, searches the Zoom endpoint list for a path containing "restore" and finds none.

In the Zoom Video SDK API, cloud recordings are recovered with a PUT request to a path ending in `status`. The Zoom plugin's Video SDK API reference lists two such operations:

```
PUT /videosdk/sessions/{sessionId}/recordings/status
PUT /videosdk/sessions/{sessionId}/recordings/{recordingId}/status
```

The first, operation `recordingStatusUpdate`, recovers a session's recordings. The second, `recordingStatusUpdateOne`, recovers a single recording and needs its `recordingId` as well as the `sessionId`.

If the script removed everything from the class, Andre wants the session-level path. If only one recording went missing, the longer path targets just that one. Both are appended to the base URL `https://api.zoom.us/v2`.